**Self-test: true or false on Claude CMEK with Azure Key Vault**

Each statement concerns a customer-managed encryption key (CMEK) kept in Azure Key Vault for Claude Platform or Claude Enterprise.

**1. Having CMEK turned on for the organization is the only Claude-side condition.**
False. The Compliance API must be on as well, and Anthropic must have approved the organization for Access Transparency.

**2. The role required to set up CMEK differs by product.**
True. Claude Platform requires an Organization Admin. Claude Enterprise requires an Owner or Primary Owner, who should also know which features turn off or change under CMEK.

**3. Anthropic can reach the key through a private endpoint.**
False. Private endpoints aren't supported, and the vault's `publicNetworkAccess` must be `"Enabled"`.

**4. A vault whose network default action is `"Deny"` can't be used.**
False. `"Deny"` works when `ipRules` contains Anthropic's outbound IP addresses. In that configuration, your own `az keyvault key` commands have to run from an address the vault allows. `"Allow"` is also accepted.

**5. The vault's region affects latency.**
True. `northcentralus` and `eastus2` give the lowest latency.

**6. A Standard vault can hold a hardware-protected RSA key for CMEK.**
False. The `"standard"` SKU supports only software-protected RSA (`--kty RSA`, 3072-bit or larger). Hardware-protected keys, whether `RSA-HSM` at 3072 bits or larger or `oct-HSM` AES at 256 bits, require `"premium"`.